**Q: I noticed the Salesforce Development plugin has a feedback command. Am I right that only I can trigger it, and Claude won't run it unprompted?**

That's correct. The plugin's listing in the Claude marketplace describes `/feedback` as "Manual-only — never dispatched by the model," so it runs when you invoke it yourself:

```
/feedback
```

The command records a quick satisfaction rating on a 1-5 scale, and the rating is recorded as local usage telemetry. It sits among the other slash commands of the Salesforce Development plugin: `/discover`, `/login`, `/logout`, `/org` and `/plugin-install`.